**`max_tokens` and streaming in the Anthropic Python SDK**

`max_tokens` sets the token limit for a Claude Messages API response. The Anthropic Python SDK requires streaming when this value is above roughly 21k. A setting of `max_tokens=20000` falls below that threshold, so it works in a non-streaming call such as this one:

```python
client = anthropic.Anthropic()
response = client.beta.messages.create(
    model="claude-opus-5-6",
    max_tokens=20000,
    messages=[
        {"role": "user", "content": "Large input that uses most of context window..."}
    ],
)
```